**Tool inputs and outputs in session traces**

*Debugging a bad tool call in Claude Managed Agents. Where are the args and the result in OTel?*

Open the tool span for that tool use. The arguments are in `gen_ai.tool.call.arguments`, and the result is in `anthropic.tool_result.content`. The prefixes differ, which matters when you write a query: the first starts with `gen_ai.` and the second with `anthropic.`.

Both need the Full content mode (`content` in the SDK), the setting that puts prompts and responses on OpenTelemetry spans. Metadata only is the default. Each span holds up to 0.75 MB of content by default. Past the limit, tool spans drop blocks from the end of the result and `anthropic.content.truncated` is set to `true`.